A plugin in Cowork is a package that extends what Claude can do. One install can bring several kinds of additions at once: skills, MCP connectors, subagents, commands, or hooks. Cowork plugins reach you in three ways. You can get them from the plugin marketplace, receive them from your organization, or upload a plugin file yourself.